**Q: Should I be archiving the threads that dynamic workflow runs create, to keep my Managed Agents sessions tidy?**

**A:** You don't need to. In Claude Managed Agents (beta), the server archives a run's threads itself, no later than the end of the run.

While the run is open, you also can't archive them. The request returns a 400 whose `error.details.error_code` is `"workflow_run_open"`. The exception is a thread that the server has already archived, which doesn't produce that error.

If you have housekeeping code that archives child threads, make it skip run threads. They are easy to spot: a run's thread carries its `workflow_run_id`, while the field is `null` on every other thread.